# What counts when something is idle? A comparison of Managed Agents limits

Claude Managed Agents (beta header `managed-agents-2026-04-01`) has several capacity limits, and they treat inactivity differently. A thread is one agent's isolated event stream, and a workflow run is a batch of work that an agent starts through dynamic workflows.

| Limit | Scope | What is counted |
|---|---|---|
| 25 child threads | Session | Idle threads too, until archived |
| 10 open runs (default) | Session | Idle runs too |
| 64 threads (today) | One run | Threads working at once |
| 1,000 threads | One run | Threads over the run's life |

**Child threads.** A subagent that has finished its task keeps its slot. Free the slot with `POST /v1/sessions/{sid}/threads/{tid}/archive`, or in Python `client.beta.sessions.threads.archive(thread_id, session_id=...)`. Advisor threads and a workflow run's threads are exempt from the 25.

**Open runs.** The cap is server-set and can't be configured. It restricts concurrency only, as no limit applies to the total runs a session starts over its life.

**Threads in a run.** Both limits are likewise fixed by the server. At 64 working threads the run waits for one to finish before creating another, and the API makes no promise about that number. Going over the server's lifetime limit ends the run with `thread_limit_error`, although the count might pass 1,000, which is therefore not a hard ceiling.

**Status is a separate matter.** A thread's `status` is `running`, `idle`, `rescheduling` or `terminated`, and `session.status` aggregates these, reporting `running` if any thread is running. An idle session can thus still hold many child-thread slots and open runs.